**The last point on my chart always droops**

*Every morning our Cowork connector-call line dips at the right edge, and the day after that the dip has moved along. Source is `connectors_used_count` from Claude Enterprise Analytics API user activity. Bug in my job?*

Probably not, if your organization runs Cowork sessions in the cloud (in Anthropic-managed environments instead of on the user's machine). The field includes successful connector calls from those cloud sessions, and its value for the most recent available day can be low until the next day's data arrives. Treat the newest day as provisional: fetch it again once the following day is available, or leave it off the chart until then. This is separate from the undercount for dates before November 9, 2026, which are not restated.